**`updatedInput` validation in PreToolUse and PermissionRequest hooks**

`updatedInput` is the tool input that a PreToolUse or PermissionRequest hook hands back in Claude Code. Version 2.1.300, released October 14, 2026, changed how it is treated, so that it is validated like Claude's own input. Two outcomes follow from the check. Keys that are unknown get dropped, and input that the tool rejects causes the call to be denied.